# Generation controls when an OpenAI SDK talks to Claude

Three request fields that OpenAI developers use to shape output are `temperature`, `top_p`, and `reasoning_effort`. Anthropic's OpenAI SDK compatibility layer, which accepts Chat Completions requests for the Claude API, treats them in different ways, and the differences depend partly on the model.

The sampling fields, `temperature` and `top_p`, can make a request fail. On Claude 4.7 and later models and on Claude Mythos Preview, the layer returns a 400 error for any `temperature` under 1 and for any `top_p` that is not `0.99`. A request carrying `temperature` 0.2 or `top_p` 0.9 is therefore rejected on those models. The recommended practice is to send neither field.

A second reason to drop them concerns the text watermark on Claude's generated text. Depending on the model, output from a request whose `temperature` or `top_p` differs from the Claude API's default might not carry that watermark. A request can thus be accepted and still produce unwatermarked text, so an application that relies on the watermark should omit both parameters.

`reasoning_effort` behaves differently again: the layer ignores it. Sending it changes nothing about the request, which matters when comparing models, because two runs with different `reasoning_effort` values are not testing different settings on Claude. This follows the layer's general pattern, in which most other unsupported fields are ignored and raise no error. A successful response is therefore not proof that every field in the request took effect.